**I added a plugin marketplace to Claude Code, and some large files in the clone are only pointers. What happened to the real contents?**

They weren't downloaded, and that is the intended behavior since Claude Code 2.1.274. Plugin and marketplace clones now leave files stored with Git LFS (Large File Storage) as pointers. To get the actual files, run this command inside the checkout:

```bash
git lfs pull
```

The command fetches the LFS files that the clone left as pointers. Both kinds of clone, plugin and marketplace, behave this way, and before 2.1.274 Claude Code downloaded those files as part of the clone.